A front-office administrator at a tool-and-die shop receives a customer's part drawing as a picture with no dimensional text in it. She wants to know what an automated intake should do with a file like that.

The `customer-inquiry-intake` skill in Anthropic's Claude for Manufacturing plugin works from a fixed principle: drawings are read, never inferred from. Where a drawing is an image with no dimensional text, the skill tells Claude to do two things. It extracts what is visible, and it marks the line for human review. It does not fill the gaps with likely values. The same principle forbids inferring a tolerance, on the grounds that inferences get priced and then contractually committed to. For the administrator, that line of the inquiry arrives flagged so that a person looks at it.